Denise runs a literacy nonprofit and has spoken with the same foundation contact for years. She worries that a letter drafted with AI help will sound like it came from a hired stranger.

The grant-rfp-writer skill in Anthropic's Small Business plugin addresses this in its drafting reference. For three kinds of writing, the reference tells Claude to read the shared voice profile: cover letters, question submissions, and any correspondence with a program officer, meaning Denise's contact at the funder. The stated aim is that these pieces sound like the organization rather than a proposal shop.

So when Denise asks for a cover letter, or wants to send the foundation a clarifying question about its solicitation, the skill's instruction is to consult that profile so that the text reads as her nonprofit's own.